Teams on Claude's Team and Enterprise plans can hand work to Claude from inside Slack. They do so by tagging Claude, which then takes on the job and gets it done. Anthropic calls this Slack feature Claude Tag and lists it on its product overview alongside Claude in Chrome and Claude for Microsoft 365 as places where Claude works within other apps.